Where is safety data stored, and who reviews it? A customer's security team may raise both questions before accepting Claude's most capable models in a vendor's product. The vendor can answer by keeping that customer's safety data in a bucket held by the vendor or by the customer itself, while the customer, if eligible, works with supported Claude models. The feature that makes this possible is Enterprise Frontier Safeguards (EFS), which approved companies can offer to their own customers in beta.